**Eight output formats for Carbone templates**

DOCX, XLSX, PPTX, ODT, ODS, HTML, Markdown and PDF make up the eight supported output formats named in the Claude plugin marketplace for work with Carbone, a declarative templating language. Across all eight, the marketplace listing claims, Claude can place correct Carbone tags inside documents it generates or build a Carbone template from nothing. The listing attaches a condition to both abilities: the Carbone Skill, the official Carbone templating reference, is installed.